The CLI Inspector and the TUI Inspector are the command-line and terminal UI versions of Inspector V2, the redesigned Model Context Protocol (MCP) inspector. Both share Inspector Core, the common layer of MCP and protocol interfaces. According to the Inspector V2 Working Group charter, by the end of Q2 these two tools should be merged to the `v2/main` branch and working end-to-end with Inspector Core.